**Troubleshooting: the compaction summary is cut off or missing**

*Applies to:* threshold compaction (beta, header `compact-2026-01-12`) in the Claude Messages API, where the API summarizes older context automatically at a token threshold and returns the summary in a `compaction` block.

*Symptom:* A long conversation reaches its threshold, and the summary ends abruptly or is absent. The request succeeded, and no error appears in the logs.

*Likely cause:* The request's output limit also caps the summary. When that limit is too low, the summary can be truncated or missing, and the API reports no error. The summary is generated within the same ordinary request that crosses the threshold: the server notices the input token count, summarizes the conversation, creates the block, and then continues the response from the compacted context.

*Where to look:* The field is `max_tokens`, spelled `maxTokens` in the Java and PHP SDKs and `MaxTokens` in the C# and Go SDKs.

*Fix:* Raise the limit. Claude Opus 5.6 (`claude-opus-5-6`) produces long summaries and needs at least 16,000. At the `xhigh` or `max` effort level, give it at least 64,000 and stream the response.

*If the summary is complete but later turns do not start from it:* Check how the client saves assistant turns. The full response content, including the `compaction` block, has to be appended to the messages. The API drops earlier content blocks based on that block being present in the next request. In Python:

```python
messages.append({"role": "assistant", "content": response.content})
```